The Faraday connector for Claude divides its tools by name prefix. Read tools (`list_*`, `get_*`) return configuration and statistics. Write tools (`create_*`, `update_*`, `delete_*`) change the user's Faraday account. According to the connector's Claude marketplace listing, catalog and configuration reads return field metadata and counts, not raw consumer records. Faraday is a customer context platform that the connector lets Claude operate in natural language.